The Life Sciences Marketplace for Claude Code is kept in the GitHub repository anthropics/life-sciences. It provides skills for life sciences research. The repository's README defines the term in one sentence: "Skills are domain-specific workflows that extend Claude's expertise." The skills it lists cover clinical trial protocols, clinical trial forecasts, scientific problem selection and the validation of designed protein binders.